X Content Intelligence is a plugin listed in the Claude marketplace for working with X (Twitter). According to its listing, it scrapes X for insights, analyzes community trends and tone, and generates content that matches what it found. That content takes the form of posts, replies and content calendars. The plugin is powered by Apify.